Mei maintains a build machine that holds only a Rust toolchain, a C compiler and a few system libraries. A colleague has changed some code in Anthropic's Rust client and asks her to check on that machine that nothing broke.

The test suite of the Anthropic SDK for Rust (anthropics/anthropic-sdk-rust) is run through a script in the repository:

```sh
./scripts/test
```

Her machine lacks one thing. Although the SDK is a Rust project, its tests need Node.js, which the contributing guide links at https://nodejs.org. Mei therefore installs Node.js before she runs `./scripts/test`.

The result matters to her colleague, because the pull request steps for the Anthropic SDK for Rust include running the test suite and confirming that all tests pass.